Some organizations provide Claude through a gateway of their own, and their people can connect to it from VS Code. With Claude Code v2.1.316 or later, the sign-in happens in the chat panel of the Claude Code VS Code extension. It works only after the gateway URL has been set on your computer, so that setup must be in place before you try. This organization-run service is called a Claude apps gateway, and the extension's sign-in controls label it **Cloud gateway**.